So that whoever picks up a contract review memo next can see where an escalation stands, the escalation has to leave a record. Teams with a ticket system or contract lifecycle management (CLM) approval workflow log it in that system. Teams without one write into the review memo the fact that it was sent, the recipient and the time. This recording is the final workflow step of the escalation-flagger skill in the commercial-legal plugin of Anthropic's claude-for-legal repository.